Someone who wants to add a reusable workflow to Claude needs code execution enabled first, because the skills feature requires it. No paid plan is necessary, since Free accounts have skills along with Pro, Max, Ultra, Team, and Enterprise accounts. A developer can reach the same capability in Claude Code, or through the API by using the code execution tool. In both of those places, skills are a beta feature.